**`external_key_id` and key rotation**

`external_key_id`, the Update Workspace parameter in the Claude API's beta organization API that attaches a customer-managed encryption key (CMEK) configuration to a Workspace, is write-once. After a key is attached, it cannot be detached or replaced with a different one. Rotation therefore takes place outside this field: rotate the underlying key on your cloud KMS, and the Workspace's `external_key_id` stays the same.